The key is registered, it appears in the list, and the coffee-subscription team's engineer still isn't done: she hasn't told Claude Platform on AWS which project space should use it. The team runs a tasting-notes writer in a workspace of its own.

Registering an AWS KMS key and attaching it to a workspace are separate steps, done on the same Claude Console page in different views. Registration happens in the **Encryption keys** section while **Organization** is selected. To attach the key:

1. Open the Data retention page at `platform.claude.com/data-controls/retention`.
2. In the dropdown menu at the top of the page, select the tasting-notes workspace in place of **Organization**.
3. Under **Encryption key**, select the registered key.

Encryption keys data goes through the AWS gateway, so IAM actions for Claude Platform on AWS govern her access to it.